**Moving an advisor configuration between Claude products**

A developer who ports an executor and advisor pair from the Messages API to Managed Agents has to change where the setting lives. The agent's `multiagent` block holds it in Managed Agents, under the name `advisor`, and that product has neither a `max_uses` nor a `max_tokens` option for it. Going the other way, the setting becomes an entry in the request's `tools` array whose type is `advisor_20260301`. Both forms enable the advisor tool, the beta feature through which a lower-cost executor model gets strategic guidance from a more intelligent advisor model.